**What Update External Key returns**

Update External Key in the Claude API returns an `ExternalKey` object, the organization's CMEK external key config. The example 200 response includes `id`, `attachment`, `created_at`, `display_name`, `geo`, `provider_config`, `type`, `updated_at` and `user_profile_id`. In it, `type` is `"external_key"` and `attachment` is `{"type": "attached"}`.

```json
{
  "id": "ekey_01SDCCSbTxrXDpWc1phhtcfK",
  "attachment": {
    "type": "attached"
  },
  "created_at": "2024-10-30T23:58:27.427722Z",
  "display_name": "prod-us-key",
  "geo": "us",
  "provider_config": {
    "kms_arn": "arn:aws:kms:us-east-1:111122223333:key/abcd1234-5678-90ab-cdef-000011112222",
    "type": "aws",
    "region": "us-east-1",
    "role_arn": "arn:aws:iam::111122223333:role/anthropic-cmek"
  },
  "type": "external_key",
  "updated_at": "2024-10-30T23:58:27.427722Z",
  "user_profile_id": "uprof_01SDCCSbTxrXDpWc1phhtcfK"
}
```